An author whose Specification Enhancement Proposal (SEP) is closed for not fitting the roadmap in the Model Context Protocol (MCP) project can take an appeal to the Core Maintainers. The reasons for the closure have to be written on the pull request. Triaging in-scope SEPs, closing the ones that do not fit, and supplying that rationale are duties of the working group's Lead.